**Case study: a GitHub Actions job that calls Claude Platform on AWS from Python**

A team wants a nightly GitHub Actions job to call Claude through Claude Platform on AWS, signing requests with SigV4 (AWS Signature Version 4) under an IAM role.

**Credentials.** SigV4 needs AWS credentials set up by a method that the SDK supports. For GitHub Actions, and for IRSA, the AWS default credential provider chain has a web identity entry that uses `AWS_WEB_IDENTITY_TOKEN_FILE` and `AWS_ROLE_ARN`. The chain's other entries are ECS container credentials, the EC2 instance metadata service (IMDS), the files `~/.aws/credentials` and `~/.aws/config` (the latter with SSO and `credential_process`), and the variables `AWS_ACCESS_KEY_ID`, `AWS_SECRET_ACCESS_KEY` and `AWS_SESSION_TOKEN`.

**Checks.** The job's first step tests the credentials:

```bash
aws sts get-caller-identity
```

An administrator separately verifies outbound web identity federation, the account setting that the gateway requires, with a command that also prints the issuer URL:

```bash
aws iam get-outbound-web-identity-federation-info
```

**Region.** The job exports `ANTHROPIC_AWS_WORKSPACE_ID` and sets the region in code instead of through `AWS_REGION`:

```python
from anthropic import AnthropicAWS

client = AnthropicAWS(aws_region="us-west-2")
```

Other SDKs name this option differently: `awsRegion` (TypeScript, PHP), `AWSRegion` (Go), `.region()` (Java, Rust) and `AwsClientOptions.AwsRegion` (C#).

**The failure.** The first run ends with a 403 `permission_error` that mentions `sts:TagGetWebIdentityToken`. The message identifies an IAM principal, here the job's role. The team grants that principal both `sts:GetWebIdentityToken` and `sts:TagGetWebIdentityToken`, because the fix is to grant the pair whichever one the error names.